The material-contract-schedule skill in Anthropic's claude-for-legal corporate-legal plugin says disclosure schedules are usually a numbered list or a table, sometimes with sub-parts by contract type. It tells Claude to match the format of the other schedules in the draft purchase agreement. Its template uses sub-parts such as customer contracts, supplier contracts and real property, following the agreement's definition structure. Entries give the agreement title, date, parties and a VDR (virtual data room) path:

```markdown
### (a) Customer Contracts

1. [Agreement Title], dated [date], between [Target] and [Counterparty].
   [Brief description if the format calls for it.]
   [VDR: path]
```